The break-trace skill is part of the GL Reconciler agent plugin in Claude for Financial Services, Anthropic's GitHub repository `anthropics/financial-services`. Its file is `plugins/agent-plugins/gl-reconciler/skills/break-trace/SKILL.md`. The skill finds the root cause of a reconciliation break, meaning a mismatch between the general ledger (GL) and a subledger. It follows the audit trail from the break row back to the originating entry on each side, then states what differs between the two entries and why.